About 25 milliseconds is the longest that a session event normally waits, under default settings, to appear in a stream served by a different self-hosted Claude Managed Agents server than the one that recorded it. The wait comes from polling: with `store.backend: postgres`, every server periodically asks the database for new events in the sessions its clients are streaming. The polling period, `25ms` unless changed, is `store.event_poll_interval` (`CMA_STORE__EVENT_POLL_INTERVAL`).